`makeApiRequest<T>` is the generic request helper that the mcp-builder skill's Node/TypeScript MCP server guide offers as an example of extracting common functionality into reusable functions. It accepts GET (the default), POST, PUT or DELETE, calls axios with `timeout: 30000` and JSON headers, returns `response.data`, and rethrows errors. The guide, in anthropics/skills, covers v1 of `@modelcontextprotocol/sdk` for projects already using it.

```typescript
async function makeApiRequest<T>(
  endpoint: string,
  method: "GET" | "POST" | "PUT" | "DELETE" = "GET",
  data?: any,
  params?: any
): Promise<T> {
  try {
    const response = await axios({
      method,
      url: `${API_BASE_URL}/${endpoint}`,
      data,
      params,
      timeout: 30000,
      headers: {
        "Content-Type": "application/json",
        "Accept": "application/json"
      }
    });
    return response.data;
  } catch (error) {
    throw error;
  }
}
```